**Q: My error handler for Claude Tag bundle plugin updates only looks at the HTTP status, but lots of different failures come back as 400. Where's the specific reason?**

Read `error.details.error_code` in the response body. The Claude API's beta Update Bundle Plugins endpoint for Claude Tag (`POST /v1/organizations/claude_tag/bundles/{bundle_id}/plugins`) puts its specific error code in that field. The status alone can't separate the cases, since several codes share one: `plugin_limit_exceeded` and `plugin_not_available` both arrive as HTTP 400, while `api_key_scope_missing` and `claude_tag_writes_not_enabled` both arrive as HTTP 403.

Keep a fallback branch too. Besides its own codes, this endpoint can return the Claude API's general HTTP errors, as any method can.